# Taking Inventory of a Workspace's Custom Skills with the Python SDK

A developer inherits a workspace on the Claude API and wants to know which custom Agent Skills it holds. Custom Skills are uploaded folders of instructions, scripts and resources. Two calls build the inventory:

```python
client = anthropic.Anthropic()

for listed in client.skills.list(source="custom"):
    skill = client.skills.retrieve(skill_id=listed.id)
    print(listed.id)
    print(f"  Skill: {skill.display_name}")
    print(f"  Latest version: {skill.latest_version_id}")
    print(f"  Created: {skill.created_at}")
```

**The list call.** Without arguments, `client.skills.list()` returns everything available to the workspace, both Anthropic pre-built Skills and custom ones, and `skill.source.type` tells them apart. The `source="custom"` filter drops the pre-built entries.

**The retrieve call.** `client.skills.retrieve(skill_id=...)` returns details for one Skill, including its display name, newest version ID and creation time.

**Reading the output.** Suppose two rows both say "Quarterly Report". That is permitted, since `display_name` doesn't have to be unique within a workspace. An explicit value can have up to 255 characters, and an omitted one is derived from the `name` in `SKILL.md`. The script prints each Skill's ID so that the two rows can be told apart.

**What the inventory reveals about access.** The developer sees Skills uploaded by other people because custom Skills belong to the whole workspace, with no scoping to an end user, conversation or session. The key that lists them can also use and delete them, as can every other key with workspace access. Any Skill that must stay separate should live in its own workspace and be accessed only with keys scoped to it.